The Claude Code holiday stickers are a free sticker pack offered in Claude Code's 2026 holiday letter with Pro, Max, Ultra or Team, including trials and new subscribers. Brilliant, a separate company, takes orders and ships the stickers, and users enter their address on its site under its terms. Orders are due by January 3, 2027. The pack is one per person, 18+, while supplies last, and ships only where Brilliant ships. It is void where prohibited and has no cash value. Anthropic can end the offer at any time, and recipients follow their own employer's gift rules.